Cortellis Regulatory Intelligence, Insira's connector in the Claude marketplace, gives users three abilities that its listing names together. They can reach subscribed and licensed content, navigate complex guidances, and track regulatory changes. According to the listing, all three happen directly within Claude, which the connector links to Insira's global regulatory content.